Elena's team builds a library-loans app. She wants something to try each change in the running app before Claude Code announces it is finished, and to describe problems without patching them.

A subagent fits: a scoped helper inside a Claude Code session, with its own context window and tool limits. She saves this as `.claude/agents/verifier.md`:

```markdown
---

name: verifier
description: Runs the app and checks the change works before the session reports done
tools: Bash, Read

---
Start the app with make run. Exercise the changed behavior and the two
nearest neighboring flows. Report what you ran, what you saw, and any
behavior that does not match plan.md. Do not fix anything; report only.
```

The frontmatter between the `---` lines gives the name, says when to use the helper, and lists its tools, Bash and Read. The body holds the instructions, including the comparison with plan.md and the order to report only.